Below roughly ten customers, a business has no statistical pattern in its customer list yet, and the honest course is to tell the owner so. The profile of ideal customers then rests on the owner's judgment, and a hunch must not be presented as analysis. Claude receives this instruction from the lead-finder skill, part of Anthropic's Small Business plugin, in its guide to deriving an Ideal Customer Profile.